**Q: Where do I set the number of pre-warmed pods in the Claude Agent SDK Kubernetes hosting cookbook, and how can I see what's in the pool right now?**

The setting is `STANDBY_POOL_SIZE`, stored in the `agent-config` ConfigMap. It controls how many warm standby pods the gateway keeps ready, so a new session can claim one instead of waiting the 10–30 seconds a pod takes to start. To check the pool's current state, call the gateway's `/api/pool` endpoint. Any valid tenant token works; this example uses the token for the demo tenant `alice`, which `kind-quickstart.sh` prints:

```bash
curl http://localhost:8080/api/pool -H "Authorization: Bearer $ALICE_TOKEN"
```